Florists using a wholesale-ordering app want a status line such as "typing…" or "pressing a key…" while Claude works on a supplier's site. The developer guessed that the operation sits in an `action` field inside the call's input and finds nothing there.

In Claude's browser use tool (`browser_toolset_20260801`), each operation is a member tool, and the `tool_use` block's `name` identifies it. The block is also tagged `"toolset_name": "browser"`. A call from `claude-opus-5-6` looks like this:

```json
{
  "type": "tool_use",
  "id": "toolu_01Ez4kLb1nQ2vXo8sJ9pWm3c",
  "name": "type",
  "toolset_name": "browser",
  "input": { "text": "white peonies" }
}
```

The `input` object holds that member's parameters and nothing else, so no `action` key exists. With the Python SDK, the app builds its status line from `block.name` after confirming `block.toolset_name == "browser"`, since both values together say which browser operation is wanted.